**How do I hand Claude all my material for a competitor teardown?**

*Hi! I've got screenshots scattered across my desktop, a few PDFs and a scoring sheet. What's the tidy way to give these to Claude Cowork, and where does the result end up?*

Set up a working folder. Drag these into one folder on your machine:

- screenshots of the competitor flows
- the competitors' help-center PDFs
- your own current screens
- your heuristic rubric

Then give Claude access to that folder in the Claude desktop app. A folder named `Competitive / Teardown-Q2` might hold `competitor-a-onboarding.png`, `competitor-b-checkout.png` and `heuristic-rubric.pdf`, for instance.

The result lands in the same place: Claude reads from the folder and writes the scored teardown back to it.